An old internal wiki note at a print shop says to make credentials "tied to nobody." A developer starting a brand-new quote generator on the Claude API is about to copy that habit.

In the Claude Console, the matching option is **Not linked** under **Linked account** in the **Create key** dialog. It yields a legacy workspace key, and this type of Developer API key should not be used for new integrations. The quote generator is new, so the wiki's advice doesn't fit it. **Linked account** determines who the key acts as, and it offers two other choices. Selecting your own name, marked **(you)**, creates a personal key. Selecting a service account creates a service account key, an option that only organization admins can pick.